Whatever an ordinary program on the user's computer can reach over the network, a Skill can reach as well, provided it runs in Claude Code. Among the surfaces for Agent Skills (reusable instructions and resources that specialize Claude), Claude Code is the one described as having full network access. By comparison, claude.ai grants full, partial or no access depending on user or admin settings, and the Claude API grants none.